**Q: Running Claude Code in auto mode with Bash sandboxing on. The proxy refused a host with `not in this command's allowed_domains`. What is `allowed_domains`, and which file do I edit?**

`allowed_domains` is a parameter on the individual command that Claude runs. It is a different thing from the `sandbox.network.allowedDomains` list in your settings, despite the similar name. When the sandbox network proxy gives this reason, the host was missing from that command's parameter.

In the auto permission mode, the fix is a request to Claude and not a file edit. Ask Claude to rerun the command with the host included in the command's `allowed_domains` parameter. For example: "Run that again with `github.com` in the command's `allowed_domains`."